A frontend developer building a sign-up form for a team tool keeps getting asked why her text fields look slightly different from screen to screen. She wants an example of a spec that leaves nothing to guess. The Canopy build plan offers one. It is the file `prompts/canopy/BUILD_PLAN.md` in Anthropic's riv2025-long-horizon-coding-agent-demo repository, which was built for the AWS re:Invent 2025 demo and is now archived and unmaintained. The plan describes Canopy, a JIRA-like project management app, and gives component styling as exact values. Its inputs are defined this way:

```
- Height: 36px (single line)
- Padding: 8px 12px
- Border: 1px solid #E5E1DB
- Border radius: 6px
- Focus: border #D4A373, ring 2px #D4A373/20
- Placeholder: color #8896A6
- Background: white
```

The focus color #D4A373 is the plan's amber accent. Written with numbers like these, every field on every screen gets the same height, border and focus treatment.